**House Style Sheet: Writing About Claude in Newsletter Copy**

Apply these entries when editing articles on Claude and the Claude API.

**LLM.** Spell out "large language model" on first use. If readers need a definition, say that it is an AI language model with many parameters, trained on vast quantities of text, and able to handle tasks such as summarizing, answering questions and generating human-like prose. Preferred phrasing: "Claude is based on an LLM that has been fine-tuned and trained using RLHF (reinforcement learning from human feedback)."

**Tagline.** The product tagline for Claude reads "AI assistant for life and work." Do not present "helpful, honest, harmless" as the slogan. Those three words make up HHH, a research framework that informs how Claude is trained to benefit society, and it is distinct from the tagline.

**Fine-tuning.** The term means further training of a pretrained model on additional data, and two statements about it are easy to blur. Claude *has been* fine-tuned already to serve as a helpful assistant, so never call it a bare language model. Developers, however, *cannot* currently fine-tune it through the Claude API. Copy aimed at readers who want to explore the option should send them to their Anthropic contact.

**MCP and MCP connector.** These are not interchangeable.

- *MCP* (Model Context Protocol) names the open protocol that standardizes how applications supply context to LLMs.
- *MCP connector* names a Claude API feature that reaches MCP servers directly from the Messages API, so the developer builds no MCP client. It supports features such as tool calling.

Always note that the MCP connector is in beta.

Wrong: "MCP is a beta feature of the Messages API."
Right: "The MCP connector, available in beta, links the Messages API to MCP servers."